Lesson planning and rubric building are the two tasks featured in the image that Anthropic placed in a changelog entry for US educators. They appear as cards labeled "Plan a lesson" and "Build a rubric", and both offer "Try in chat". The image depicts the Teachers page of Claude for Teachers, the offering that verified US K-12 educators can use for free.